**Who stores a new plugin version, and who can rescan one**

Many repairs in the Claude Platform Plugins API end with the instruction to store a new version. The route for doing so is set by two properties of the plugin: its owner, and the kind of marketplace that holds it.

An organization-owned plugin in a `manual` marketplace is the case that the API handles directly: you upload a version. The upload carries a risk when the plugin is not pinned (pinning happens when someone sets `served_version_id`), because content scanning can then cause members to lose the plugin.

A member-owned plugin in a `manual` marketplace is closed to API uploads. Its owner adds versions in claude.ai.

A plugin in a marketplace synchronized from Git takes its versions from the repository. Edit the files there, and the next synchronization stores the result. A person who manages the marketplace can start a synchronization in claude.ai, but the API has no way to start one.

Ownership also limits how unchanged files get another content scan. The API offers no rescan request, and reading a version never triggers a scan. Two routes exist:

- For an organization-owned plugin in a `manual` marketplace, upload the identical files as a new version, which is scanned separately.
- Use the retry in claude.ai, when it is offered. It scans the waiting version, or the served version when nothing is waiting. Other versions, such as a release pipeline's new build, are out of its reach.

Contact support when both routes are closed.